Giving a team a structured coding plan to review before a coding agent writes anything was the purpose of a layer that CodeRabbit built on Claude. A coding request goes into this layer first, and the agent receives the work afterward. Anthropic told the story on May 27, 2026, in an installment of its "How startups build with Claude" series titled "How CodeRabbit used Claude to build an agent orchestration system."